**`limited` cloud environments and the web tools**

A `limited` cloud environment in Claude Managed Agents (beta) has a set of allowed hosts, and that set reaches beyond the sandbox. It also constrains `web_search` and `web_fetch`, even though both tools execute on Anthropic's servers. The allowed hosts add to the other limits on these tools, which are each tool's domain list and the organization's web search and web fetch settings in the Claude Console.